Nightly backups of a laundromat chain's loyalty database need somewhere to go, and the developer notices a bucket already in the AWS account: the one connected to the chain's machine-troubleshooting chatbot on the Claude API. Adding a folder there looks harmless.

That bucket is customer-owned storage for Enterprise Frontier Safeguards (EFS), which is in beta, and owning it doesn't make it general-purpose space. A single kind of write is allowed: the team's response files, and only if the bucket receives Safety Cases, which people at the organization review under EFS. Nothing else may be written, and the remaining contents must be left as they are. Backups, scratch files and reorganized folders are all ruled out. The database dumps need a different bucket, and the backup job should not target the EFS one.